**The `error` field isn't guaranteed at the PAR and token endpoints**

`error` normally holds a string in failures from the Claude Platform OAuth (beta) token and pushed authorization request (PAR) endpoints. Rate limiting, an outage, an unknown `grant_type`, or an overlong parameter can produce another format, possibly not JSON. Without a string `error`, apply the first rule that matches:

1. On a refresh, whatever the status, use the separate handling for a failed refresh.
2. On `501`, don't retry, because Anthropic has turned the endpoint off.
3. On `429` or `5xx`, retry with backoff.
4. On anything else, treat the request as faulty.